A ski resort's snow-report writer reaches Claude through Bedrock. Looking at the line that creates the client, a new engineer cannot say which region the requests go to, because nothing there states it. It has simply worked on the 0.x `anthropic` Python SDK, and the upgrade to 1.x is scheduled.

Clients like this may be relying on the old region fallback from 0.x, so every Bedrock constructor call needs review during the upgrade. Both the synchronous and the asynchronous class count:

```bash
rg -n -F -e 'AnthropicBedrock(' -e 'AsyncAnthropicBedrock('
```

For each hit, the engineer works out where the region comes from and whether the client depends on that fallback. Constructors in tests, README snippets and notebooks are included, while installed packages and vendored code are not. The `anthropic[bedrock]` extra in the dependency list is unchanged in 1.x.